`sshHostSandboxUnavailable` in Claude Desktop's configuration takes `refuse` or `warn`, written in lower case. The key controls whether Code sessions over SSH are stopped or only warned on a host where the policy's sandbox can't start. Any other value that isn't empty counts as `refuse`, so `Warn` with a capital letter stops sessions. After the key changes, expect Claude Desktop to ask users to restart it, including users who don't use SSH.